An onboarding tool that adds Claude Enterprise users to an RBAC (role-based access control) group may read two things back from Anthropic's API: the group's roles and the group a membership belongs to. Both reads break quietly on API version `2026-10-21`, which newer SDK and `ant` CLI releases send by default, because `roles` and `group_id` are no longer returned. For group create, list, retrieve and update responses, the tool should read `role_ids`. For member list, add and remove responses, it should read `rbac_group_id`.